**Q: My lab just got single-cell RNA-seq data back. Can Claude actually do the quality control step, or will it only talk about it in general terms?**

Claude can run it with the single-cell-rna-qc skill. That skill gives Claude the ability to perform quality control (QC) on single-cell RNA-seq data, so you get an analysis of your data and not only advice about it. The skill follows scverse best practices, uses MAD-based filtering, and produces comprehensive visualizations of the data. You add it once, either in Claude Code or in Claude.ai, and it accepts single-cell RNA-seq data stored in .h5ad and .h5 files.